**I need database rows from lease agreements, each with proof. What's the approach on the Claude API?**

*Our app stores rent, start date and term. Reviewers want to click any value and see the passage it came from.*

Enable citations on each document and get the structure through your prompt, because structured outputs cannot be combined with citations. Ask Claude, for example `claude-opus-5-6`, to answer with one line per field, then parse those lines into records in your own code.

Watch for JSON-only wording in both the user prompt and the system prompt. An instruction such as "Return only a JSON object, no other text" raises no error and the request succeeds, but the response might contain few or no citations. Also check that every field came back with a value and a citation, since the API guarantees neither.